Claude Opus 5.6 and Claude Sonnet 5.6, both launched on December 21, 2026, deliver thinking summaries only once the reasoning has ended. A thinking summary is a condensed account of the model's reasoning that an app can show. Because of this timing, an interface that displayed summaries live can't use them as a sign of progress on these two models, and it needs another progress indicator.